**What are `programs` and `enforcement_status` in a Claude API user profile, and do I fill them in?**

*New to this. The create response for my end customer's profile has fields I never sent.*

Anthropic sets three fields itself, so keep them out of your create request. On a new profile they can look like this:

```json
{
  "programs": {
    "cyber": null
  },
  "enforcement_status": "unrestricted",
  "enforcement_actions": []
}
```

`programs` gives the end customer's status in each Anthropic program that the API reports, such as the Cyber Verification Program under `cyber`. Attribution, meaning tying a request to an end customer, makes no use of it. `enforcement_status` and `enforcement_actions` show any restrictions or bans that Anthropic has open on that user profile.